# Troubleshooting Claude Code server-managed settings

These entries cover server-managed settings, the Claude Code configuration that Claude for Teams and Claude for Enterprise organizations deliver from Anthropic's servers.

**"You don't have access" on the settings page.**
The page is Organization settings > Claude Code > Managed settings in the claude.ai console (https://claude.ai/admin-settings/claude-code). In a Team or Enterprise organization, ask an Owner or Primary Owner to make the change for you.

**The editor underlines a setting that you know is valid.**
An error on a valid setting doesn't prevent saving. The editor's schema can trail Claude Code releases and report `Errors detected in schema`. Check that the underlined part is a documented setting value or hook event and not a duplicate key, then choose **Save with errors**. Claude Code validates the settings when it loads them.

**Policy applies on laptops but not in cloud sessions.**
If the policy was deployed as endpoint-managed settings, meaning MDM profiles, OS policies, or managed settings files on devices, it never reaches cloud sessions in Anthropic-hosted environments. Configure server-managed settings in addition. Sessions in a self-hosted environment also read the managed settings file in the runner image, subject to settings precedence.

**Developers are asked to approve something after a hook was added.**
This is expected. Server-managed hooks use the `settings.json` format and execute shell commands, for instance a `PostToolUse` hook with matcher `Edit|Write` that runs `/usr/local/bin/audit-edit.sh`. Users approve such hooks first when Claude Code asks.

**Your provider or gateway is set under Organization settings > Desktop 3P at claude.ai.**
The server-managed settings guide is the wrong one for that setup. Use the Enterprise Admin Console guide.